A data analyst, Ingrid, has been given a Google Cloud project and a workspace ID that starts with `wrkspc_`. She wants a first reply from Claude in a Python script before lunch, and she has no Anthropic key.

None is needed. `AnthropicGoogleCloud` in the Anthropic Python SDK authenticates with Google credentials, and Application Default Credentials (the credentials found through `google.auth.default()`) are the recommended route. Ingrid installs the extra with `pip install "anthropic[google_cloud]"` and runs `gcloud auth application-default login` first. Her script then sends one message to `claude-haiku-5-5` and prints only the content blocks whose type is `"text"`:

```python
from anthropic import AnthropicGoogleCloud

client = AnthropicGoogleCloud(
    project="your-gcp-project",
    location="us-central1",
    workspace_id="wrkspc_...",
)

message = client.messages.create(
    model="claude-haiku-5-5",
    max_tokens=1024,
    messages=[{"role": "user", "content": "Hello!"}],
)
for block in message.content:
    if block.type == "text":
        print(block.text)
```